**Why a setup code from this morning was rejected**

At a small architecture studio, the Slack admin got a code from Claude at 9:00 and forwarded it to the partner who owns the Claude organization. The partner pasted it on the setup page after lunch, and the console said the claim code is invalid, expired, or already used.

The code was a Claude Tag pairing code, which links a Slack workspace to a Claude organization and comes from sending `@Claude connect`. Pairing codes are single-use and expire 15 minutes after Claude posts them. The console shows this message when the code was already redeemed, timed out, or came from a different workspace. Here it had timed out hours earlier. The admin needs to send `@Claude connect` again while the partner is ready to paste the fresh code right away.